# Worked example: closing two items in one TRES session

This example follows the instructions of the `tres-invoice-bill-matching` skill from the TRES Finance plugin for Claude Code. A user wants to close a bill and then an invoice in the connected ERP, the company's accounting system.

After identifying the organization, the skill has Claude carry out Step 1: it runs the `integration` query, filtered on `isErp=true`, to confirm that an ERP is connected.

The user supplies a transaction hash, so the transaction is fetched with `transaction(identifier:)`. Bills come from `erpBills`, whose results include embedded match suggestions. The user picks a match and approves the summary, and `matchApAr` links the sub-transaction to the bill. A separate yes to the sync question triggers the push to the ERP:

```graphql
mutation Sync($txIds: [String]!, $entityType: String!) {
  syncSpecificTransactions(transactionIds: $txIds, entitySourceType: $entityType) { status }
}
```

Step 7 follows with the question "Match another transaction or invoice/bill? (y/n)". The user answers yes. The flow restarts at Step 2, and the `integration` check is not repeated, since the ERP is cached for the session.

For the invoice, the query is `erpInvoices`, which also embeds suggestions. Pre-computed sub-transaction-to-invoice suggestions are available from `subTransactionToInvoiceMatchSuggestions` as well. After approval, `matchApAr` runs again, this time with `entityType` set to `"invoice"`.

At the second Step 7 prompt the user answers no. The skill's closing line is "Done. Closed {n} item(s) this session.", where `{n}` is the number of items closed.